**`web_search` or `web_fetch` in an agent definition**

`web_search` or `web_fetch` appearing in an agent's definition is not evidence that the tool works in self-hosted Claude Managed Agents. Web tools have to be turned on first. Even then, an inference provider or gateway format that lacks support causes the agent to run without the tool, with no error and with the definition unchanged. A custom tool or an MCP server can provide web access instead, because custom tools, MCP tools, and the tools your workers run are available with every provider.